**Q: Checking my understanding of Anthropic's Small Business plugin: in Salesforce, a call or email is logged as a `Task` and a meeting as an `Event`?**

Correct. The CRM field mapping in the plugin's `crm-of-record.md` says Salesforce activity is logged as a `Task` for a call or email and as an `Event` for a meeting. `WhoId` is set to the contact and `WhatId` is set to the opportunity.

The mapping handles the other two CRMs differently. In HubSpot, activity is logged as a note on the contact timeline. In Zoho CRM, it is logged as a record in `Calls` / `Tasks`, or as a Note.